**Q: Am I right that Claude is behind Sonar's AI features in the IDE and in CI too?**

Yes, according to Sonar's listing in Anthropic's "Powered by Claude" directory of businesses that use Claude. The listing says Claude powers Sonar's AI features across CI (continuous integration), IDEs and AI agents. Sonar's platform, SonarQube, provides AI code verification, which helps developers automatically detect and fix quality, reliability and security issues. The entry adds that Sonar's solutions guide agentic development, verify agentic output and solve identified issues through automated remediation. Sonar appears under Cybersecurity and Coding tools.